An organization with zero data retention or customer-managed keys might expect upload screening on claude.ai to behave differently. It doesn't: the process by which the AI security server allows or denies a member's file is the same with either one. That process is the file check, part of Inference hooks and in beta for Claude Enterprise organizations.